A wildlife charity streams a nest camera into a video session, and its volunteer programmer, Tomás, wants his C++ code to be told whenever a new picture arrives and whenever the feed switches on or off.

He implements `IZoomVideoSDKRawDataPipeDelegate`. The Zoom Video SDK Linux API reference, bundled in the Zoom plugin in Anthropic's `knowledge-work-plugins` repository, calls it the video/share raw data sink, meaning the receiving end for raw video and shared content. It has two callbacks:

```cpp
class IZoomVideoSDKRawDataPipeDelegate {
public:
    virtual void onRawDataFrameReceived(YUVRawDataI420* data) = 0;
    virtual void onRawDataStatusChanged(RawDataStatus status) = 0;
};

enum RawDataStatus {
    RawData_On,
    RawData_Off
};
```

Frames reach `onRawDataFrameReceived` as a pointer to `YUVRawDataI420`, the SDK's I420 raw video class, so Tomás puts his image handling there. Changes of state reach `onRawDataStatusChanged`, whose `RawDataStatus` argument is either `RawData_On` or `RawData_Off`.